**Following the intake through `demand-draft`, stage by stage**

The `demand-draft` skill, found in the litigation-legal plugin of Anthropic's claude-for-legal repository, builds a demand letter on an intake file completed earlier. What the intake recorded comes back for confirmation at successive stages.

**First, the posture step.** Ahead of the pre-draft gate, a checklist run before drafting, Claude is to confirm four matter-level settings: tone, response window, marking and signer. An intake with a `## Posture` section supplies them for confirmation. Where that section is absent, Claude asks the user. A practice-level default is not an allowed substitute, since the skill regards tone and terms as case-by-case.

**Next, gate items 1 to 3.** All three quote the intake back to the user. The privilege filter item shows the intake's filter list and asks for a yes or no that none of it will appear in the draft. The admission risk item takes a separate answer for every listed risk on whether its phrasing is controlled or removed. The accord-and-satisfaction item shows any flagged risk and asks if the demand inadvertently satisfies or accepts a separate claim.

**Later, gate item 6.** The intake's tone posture returns here as relationship-preserving, measured or scorched-earth. The user confirms it, because verb choice, framing and consequence language follow from it.

**Last, gate item 7.** The factual accuracy item sets the standard for what the letter asserts: each fact must be verified, and "probably true" does not meet it. Any fact still unverified is listed at the gate and then marked in the draft itself with this flag:

```
[VERIFY: ___]
```